After a successful call that turns off a Claude API key, the response describes that key: its ID (`id`), name (`name`), kind (`key_type`), creation time and creator (`created_at`, `created_by`), expiry (`expires_at`), a redacted hint (`partial_key_hint`), whom it acts as (`principal`), where it belongs (`scope`) and its state (`status`). A `type` field always reads `"api_key"`. Together these fields form the `BetaAPIKey` object, the return value of the beta Disable API Key endpoint.